A data engineer has a script that saves each piece of Claude's streamed reply in Claude Code. He tries to look up every saved reply in the session transcript by its id, and none of the lookups match.

His script is a MessageDisplay hook, which Claude Code runs on batches of lines as an assistant message streams to the screen. The `message_id` it receives is a UUID for the message being displayed, such as `5b2a9c8e-1f63-4d8a-b7c4-9e0d2a6f1c3b`. It is a different identifier from the API's `msg_…` id, so it cannot be matched to message ids in the transcript.

The field does have a reliable use: every batch of the same message carries the same `message_id`. He can group batches by that value to rebuild one reply, and he should drop the transcript lookup by id.